Waiting for the agent to report on a finished workflow run is unreliable once a Claude Managed Agents (beta) session has been interrupted. After `user.interrupt`, the agent's turn on the ending notice might not arrive. The client has two options: prompt the agent with a `user.message`, or read the run's `result` without involving the agent. The end of the run remains visible either way, because a run that ends after the interrupt still emits `workflow_run.status_ended`.